**What does a Workload Identity Federation profile look like?**

*Full JSON example, please. My identity provider's JWT is mounted as a file.*

Here is `configs/production.json`, which sits in the Anthropic SDK's configuration directory and defines a profile named `production`:

```json
{
  "version": "1.0",
  "authentication": {
    "type": "oidc_federation",
    "federation_rule_id": "fdrl_...",
    "service_account_id": "svac_...",
    "identity_token": {
      "source": "file",
      "path": "/var/run/secrets/anthropic.com/token"
    }
  },
  "organization_id": "00000000-0000-0000-0000-000000000000",
  "workspace_id": "wrkspc_...",
  "base_url": "https://api.anthropic.com"
}
```

Watch the nesting. The `authentication` block has type `oidc_federation` and holds the rule ID, the service account ID, and `identity_token`, which points at your JWT file. The fields `organization_id`, `workspace_id`, and `base_url` go at the top level. Replace the placeholder IDs and the all-zero UUID with your own values.